**Worked example: recommending lessons to a colleague**

Priya already has Claude Code installed and has sent it a few prompts. She asks her teammate Tomas what she should study in Claude Code 101, the Claude Academy course. She names two gaps: she lacks a clear picture of how the product operates, and she has no routine for using it day to day.

Tomas maps the first gap to the part titled "What is Claude Code?". It contains only two lessons, "What is Claude Code?" and "How Claude Code works", and the second title matches her question almost word for word.

For the second gap he points to "Daily workflows". He lists its three topics for her:

- the explore → plan → code → commit workflow, whose four steps run in that order
- context management
- code review

That makes five lessons aimed at the needs she described, two from the introductory part and three from the workflow part.

Priya then asks how the course finishes and whether each part has its own test. Tomas explains that Claude Code 101 has one quiz in total, labeled "Quiz 1 of 1" and titled "Course quiz". Its listed length is 3 minutes, and it is placed at the end of the course. The item that follows it is the completion badge. His five recommended lessons are only a portion of the course, since two other parts also come before that quiz.